**I'm new to Zoom RTMS and figured I could just open a connection every time a "started" webhook shows up. Keeping a list of what I'm connected to is optional polish, right?**

No. The RTMS lifecycle flow document in the partner-built Zoom plugin (in the anthropics/knowledge-work-plugins repository) labels session tracking **CRITICAL** and says: "Track active sessions to prevent duplicate connections!" RTMS delivers live audio, video, screen share, transcript and chat data over WebSockets after Zoom sends `meeting.rtms_started`, `webinar.rtms_started` or `session.rtms_started`. Your backend has to remember which streams it is already connected to, so that it does not open a second connection to the same stream. The document's example does this by recording each active stream under its `rtms_stream_id` and checking that record before connecting.